**We run self-hosted Claude Managed Agents with Docker Compose and are about to roll back. Which files matter, and do I need to keep anything from the newer setup?**

Two files matter: `.env` and `compose.config.yaml`. First, save a copy of both from the new Compose directory. Repeating the upgrade overwrites them, and they might contain the only copy you have of a secret. Then open `.env` and `compose.config.yaml` in the old Compose directory, the one where the stack ran before the upgrade, and work with those. The old server needs its earlier files because it can't start with a setting from a later release.